# Rollout plan: an MCP server and its authorization server on a Kubernetes tunnel

This plan covers a Claude Enterprise MCP tunnel deployed from the Helm chart. The same chart values serve Helm, Argo CD, and `kubectl apply`.

**Scope.** Two routes (name-to-URL mappings) are needed. `hr` points to an MCP server that requires OAuth. `auth` points to its authorization server, which runs inside the network and therefore needs a route for sign-in through the tunnel. An authorization server whose source-IP allowlist blocks Anthropic would need one for the same purpose.

**Exposure check.** A route makes all paths on its host and port available to Claude and to any process that can reach the proxy. Both targets fit the rule for what may be routed: OAuth-requiring MCP servers and, where sign-in needs it, their authorization server.

**Values for the MCP server.**

```yaml
gateway:
  config:
    routes:
      hr: http://hr-mcp.example.corp:8080
```

Proxy settings, if any change, also sit under `gateway.config`.

**Egress policy.** Where the chart's egress policy is on, add the server to `networkPolicy.egress.mcpServers`, which is a top-level value and not part of `gateway.config`. If that list is empty now, the first entry cancels the default rule allowing all pods in the release's namespace, so enter the existing servers at the same time.

**Sequence.** Repeat on every cluster that runs the tunnel stack:

1. On Argo CD, turn off automated sync for these steps.
2. Edit the values.
3. Apply the change to the running stack.

**Connector.** The authorization server has no route on the tunnel yet, so the standard connector steps in claude.ai do not apply. Set up OAuth sign-in through the tunnel in their place.